Ravi has to replace a deprecated logging call throughout a large repository. He started planning the split himself: divide the folders, create a separate checkout for each portion, and ask Claude Code for one worker per checkout.

The `/batch` command already packages that arrangement. It is a skill in Claude Code that has Claude split one large change into 5 to 30 worktree-isolated subagents. A subagent is a delegated worker that does its task in its own context, and a worktree is a separate git checkout, so each worker edits its own copy of the files.

```text
/batch
```

`/batch` is not a separate coordination style alongside subagents, agent view, agent teams, dynamic workflows, and projects. It is a packaged use of subagents and worktrees. Ravi should expect higher token usage, since running several subagents at once multiplies it.